**Can I link a brand-new, empty Azure subscription in Anthropic's Verification Portal now and deploy Claude to it later?**

The order has to be the reverse. For Azure, a Claude model must already be deployed in Microsoft Foundry, in the same subscription that you plan to link, before you begin the linking steps. Deploy the model first, then go to the Verification Portal at portal.anthropic.com and enter the subscription ID and the directory (tenant) ID. You will also need an Azure directory admin and subscription owner available to run the setup that the portal displays.